A technical writer following a hands-on exercise would rather click through a web page than type JSON into a shell. She has an agent and wants its next conversation to share saved notes with later ones.

The Console at platform.claude.com supports this for Claude Managed Agents. While creating a session on the workspace's sessions page, she attaches a memory resource. It points to a memory store, a persistent store that the agent reads and writes across sessions, and it has three settings: Memory store, Access and Instructions.

Anthropic's "Agents that remember" workshop fills them in this way:

- Memory store: cwc-memory
- Access: Read & write
- Instructions: Track which CwC sessions I have attended, resource links I mention, and anything I flag to follow up on.

The workshop pairs the resource with the agent `cwc-agent` and the environment `cwc-env`, and attaches the same store to both the write session and the recall session.